A man who organizes a neighborhood tool library once lost access to a hosting account, and the lending site went dark for a week. For its replacement he wants to know whether a provider could switch his app off again, and how exposed it would be to attackers.

Caffeine, the AI app builder available as a connector for Claude, addresses both worries in its marketplace listing. The listing claims that "Unlike a normal cloud account, your apps can't be taken down or shut off." It also says Caffeine apps are "built to be immune to infrastructure hacks and traditional cyber attacks." The listing ties these properties to where the apps run: Caffeine deploys each one onto the Internet Computer (ICP), which it calls a sovereign, serverless cloud. These are Caffeine's claims about its own product.